**Q: For Zoom's Windows Meeting SDK, I believe the flip-model D3D11 renderer ranks highest and GDI ranks lowest. Do I have that right?**

You do. The Zoom plugin for Claude gives the hierarchy of rendering backends in the Zoom Meeting SDK for Windows as D3D11 FLIP > D3D11 > D3D9 > GDI. The top entry, D3D11 FLIP, is D3D11 with the DXGI flip model and uses `DXGI_SWAP_EFFECT_FLIP_SEQUENTIAL`. That swap effect requires a dedicated child HWND (window handle). The plugin's Custom UI architecture page treats this requirement as further confirmation that in Custom UI mode, where your app supplies the meeting window, the SDK renders into a child window of its own.